An engineer on an Enterprise plan, Dmitri, wants Claude to use a server his department built. He runs `claude mcp add --web` in Claude Code, and the command stops.

On Team and Enterprise plans (claude.ai login, v2.1.332 or later), the command stops when the address is neither a connector the organization added nor a verified directory listing. It also stops on the message `Claude Code couldn't check this address`. A connector is an MCP server added on claude.ai.

Dmitri first looks at claude.ai/customize/connectors. If the connector is listed, he connects it, then runs `/reload-plugins` in an open session or starts a new one. If it's missing, he asks an Owner to add it in **Organization settings > Connectors** on claude.ai, or adds it there himself if he can. After that he runs the command again.